**Q: I've been budgeting $10 and $50 per million tokens for Claude Fable 5.1. I heard Claude Fable 5.2 is a fifth cheaper on both input and output. Correct?**

That's correct. Anthropic prices Claude Fable 5.2 at $8 per million input tokens and $40 per million output tokens. Claude Fable 5.1 costs $10 per million input tokens and $50 per million output tokens, so both rates drop by 20%. At those prices, one million input tokens plus one million output tokens comes to $48 on Claude Fable 5.2, against $60 on Claude Fable 5.1.